**New to this. When I list my organization's members through the Claude API, what do I learn about each person? I mostly want to know when they joined.**

The join time is included. The List Users endpoint (`GET /v1/organizations/users`) describes each member as an `OrganizationUser` object with six fields:

- `type` is the object type, always `"user"`.
- `id` is the user's ID, for example `user_01WxYzAbCdEfGhJkMnPqRsTu`.
- `email` is the user's email.
- `name` is the user's name.
- `role` is the user's organization role, such as `admin`.
- `added_at` records when the user joined the organization.

The `added_at` value is an RFC 3339 datetime string, a standard timestamp format that looks like `2024-10-30T23:58:27.427722Z`.